**Tracing a deprecated Claude model to its C# SDK release**

A C# developer who finds an older Claude model marked as deprecated can trace the change to a specific release of the Anthropic C# SDK. For Claude Opus 4.1, the marking dates from 2026-06-05 and version 12.26.0. For Opus 4 and Sonnet 4, it happened on 2026-04-14 in version 12.15.0. The deprecation on 2026-02-19, in version 12.8.0, applied to `haiku-3`.